**`prefix_mismatch_behavior` is `"error"`. How do I read the result?**

This setting, found under `thinking.block_binding` and enabled by the `thinking-binding-controls-2026-08-01` beta header, makes the Claude API fail a request when a thinking block fails the prefix check. That check matches returned thinking to the conversation that produced it, on models such as Claude Fable 5.1.

On a 200, look at `input_transformations`. An empty array means every thinking block got through: none failed the check and none was dropped.

On a 400 saying the block is bound to a different conversation, a block failed. The error message opens with the path of the first block that failed, which tells you where in the request to look. When testing compaction, read this on the first request after you swap in the compaction block.